Portable paths to MCP server scripts bundled inside a Claude Code plugin are written with a variable at the front of the path. The `.mcp.json` of enterprise-devops, the sample in the advanced example of plugin-dev's plugin-structure skill in Anthropic's anthropics/claude-plugins-official repository, points to all three of its server scripts this way, using `${CLAUDE_PLUGIN_ROOT}`. Its kubernetes server is started as follows:

```json
"command": "node",
"args": ["${CLAUDE_PLUGIN_ROOT}/servers/kubernetes-mcp/index.js"]
```